**Q: I did one run with XML tags and one without, and the tagged reply was better. Case closed?**

Not yet. Claude's replies vary, so a single comparison of a prompt with and without XML tags (the angle-bracket labels, such as `<new_policy>`, that mark each part of a prompt) is only a start.

To test the prompt many times, use an eval. An eval is a test that measures Claude's replies against goals you set. For a Claude Platform app that summarizes a returns policy, a goal could be that Claude summarizes the new policy and not the old one. The Introduction to evals course on Claude Academy shows how to do this kind of testing.